**Per-message effort message: append it, then leave it**

The `system` message for per-message effort (Claude API beta, select models) has two standing placement requirements. It goes after everything already sent to the API, and it stays in that same place in later requests of the conversation. A third requirement applies when the effort message, whose `content` is empty, sits next to a `system` message that does have content: the two messages must both obey the placement rules for mid-conversation system messages.